A managing director sends back a slide with the note "too much text," and the analyst needs a concrete limit to edit toward. The text density guidelines in the Pitch Agent's pitch-deck skill, part of Anthropic's anthropics/financial-services repository, supply one. A content box should hold a maximum of 6-7 bullets, adjusted based on space, and each bullet point should take a maximum of 2 lines. Parenthetical examples belong on the same line as the bullet or indented below it. The guidelines also say to avoid orphan words, meaning single words left alone on a new line, by adjusting line breaks. The analyst cuts her nine bullets to six, shortens the ones that ran to three lines, and moves breaks so that no word sits by itself.